An incident responder is looking at a fraudulent sign-in form and needs to learn where the usernames and passwords entered into it end up. Outtake's Recon Agent, a long-running autonomous cyber investigator built on Claude, can interact with malicious login pages directly to see where stolen credentials actually go.

The agent can also read, write, and run code. Anthropic's July 22, 2026 article on Outtake ties these abilities to the workflow the agent carries out: gathering evidence from an impersonation, following leads to connected infrastructure, and mapping the adversarial network. Jack Hayford, engineering lead for Outtake's agent platform, gave the reason coding ability matters: “Every investigation is different, and deeply technical.” He said the agent “needed coding muscle and capability.”